**Our gateway keeps the stream open with pings while the model thinks, but Claude Desktop gives up before any output arrives. Can we make it more patient?**

Yes. In Claude Desktop on 3P (the third-party deployment of the app), set the managed-configuration key `inferenceStreamIdleTimeoutSec`, which the app labels "Stream idle timeout". It controls how many extra seconds the app waits for model output on a streaming response that is sending nothing but keep-alive pings.

The value is an integer between 300 and 1,800, and the default is 300. The key works only with the Gateway inference provider. It has been available since version 1.44121.1. On the Code tab, values above 900 have no further effect.